The `effort` setting has suggested values for computer use on Claude Opus 4.7, which supports computer use only through the `computer_20251124` tool version (a version that requires a beta header). Anthropic's internal benchmarking suggests `high` as the default for this model and tool. For high-throughput or cost-sensitive workloads, the same benchmarking suggests `low`.